**How one agent reaches its teammates mid-task**

When a lead agent wants to redirect two helpers, or a helper wants to tell the lead something before finishing, the text has to arrive inside the recipient's Messages API conversation. The Claude Cookbook's Python recipe on multi-agent teams under latency pressure and budgets handles this by attaching the text to the end of the next tool result that each recipient gets. The client-side tool that triggers the delivery is `send_message`. Its input needs a non-empty string array `recipient_ids` (`minItems` 1) and a string `content`; neither is optional:

```python
{"recipient_ids": ["helper1", "helper2"], "content": "Report what you have so far."}
```